**I administer our AWS account, and a developer asked me for access to Claude on Bedrock. Which policy do I give her, and do I have to build the role by hand?**

For Claude in Amazon Bedrock through the bedrock-mantle endpoint, work in IAM Identity Center, AWS's service for signing in. Create a permission set, which holds the policies listing what a role may do, and add the AWS managed policy `AmazonBedrockMantleInferenceAccess` to it.

Then assign the permission set to your developer in the AWS account she'll call Claude from. That assignment creates the role in that account, named after the permission set, so you don't build it separately. A model's first use in the account also needs AWS Marketplace permissions in the same permission set.